The science reference of Anthropic's `k12-lesson-plan-creation` skill has a grades 3–5 non-negotiable about crosscutting concepts, abbreviated CCC. Students must name these concepts explicitly, and leaving them implied is not enough. Teachers should post the relevant CCC and require students to use it both in discussion and in writing.